A public affairs writer had told Claude, in a project on Claude for Government Web, to follow the office's house style. After he imported the project into Claude Desktop, new drafts ignore those rules.

Claude Desktop holds back imported project instructions until you accept them. Open the project after the import, and its page shows a notice that the instructions came from an import. There are two ways to accept them:

- **Review instructions** lets you edit the instructions and save them.
- **Use as is** accepts them unchanged.

Claude doesn't follow the instructions until you do one of these. Projects that arrive through a zip file import from another computer need the same acceptance. Claude Desktop versions earlier than 1.25927.0 behave differently: they follow imported instructions straight away.